Membership in an organization on a Team or Enterprise plan makes an upgrade unnecessary for a person whose Free Claude account was turned away while signing in to Claude for Outlook. The fix happens on the page open in the browser. There the person switches to the organization by way of "Try a different account", picks it, and then presses "Connect" a second time.